A variable like `SSL_CERT_FILE` placed in Claude Code settings may be ignored from version 2.1.300 onward, along with other CA-bundle, tool-proxy, git TLS and git config variables. When running under Claude Desktop, only the ones in project settings are disregarded. The sessions subject to this behavior are `CLAUDE_CODE_PROVIDER_MANAGED_BY_HOST` sessions.